Nothing has been run yet for a beekeeping supplier's Claude-powered advice assistant. The test questions exist, along with a second model that grades each answer, and the developer is pasting prompts into a word counter to work out what testing will cost.

Word counts are the wrong input for costing an eval hill-climb, the loop that reruns a fixed eval after each change to the app. The token counts come from the `usage` fields recorded for each case, summed across all cases in a recent results file. With no results file available, a small sample run supplies those fields, so the developer runs a handful of questions first. Because this eval is model-graded, the judge model's calls go into the sum alongside the assistant's own. The total is then multiplied by the provider's per-token prices to cost one pass.